**Q: I chose the Default row in Claude Code's `/model` picker and got "Can't switch to the default model". Which model am I on now, and why was I refused?**

You're still on the model you had before. Claude Code shows this error when you pick the Default model, whether through the Default row in the `/model` picker or by typing `/model default`, and the switch is refused because of your organization's managed settings. Read the text after the colon, since it names the cause. One wording points to a `deniedModels` list, another to an `availableModels` allowlist, and a third says Claude Code couldn't read the managed settings. A session that fails to start with a `Claude Code can't start` message is a separate error.